Putting daily figures next to monthly figures on one dashboard confuses readers, so every metric on it should share a single time period. A bare number is a problem as well, since it means nothing without context. The remedy is to display the present value together with the direction of the trend and something to compare against, such as a target, a benchmark or the previous period. Both rules belong to the principles for product dashboards in the metrics-review skill, which ships in Anthropic's product-management plugin.